Enterprise Frontier Safeguards (EFS), in beta, suits organizations that want Claude's most capable models and need their Sealed Safety Data (encrypted prompts, responses, and model reasoning) to stay in their own cloud account. It includes two parts, and you get both. The first is customer-owned storage, a bucket that receives the Sealed Safety Data. The second is review by your own team of Safety Cases, the flagged cases found by automated safety monitoring.